A developer at an advertising agency paused upload screening for an afternoon to debug her rules. After she switched it on again, her server stopped receiving the documents' bytes.

This is how file checks (in beta) behave in Inference hooks for Claude Enterprise. **Check files**, off by default, sends the AI security server a file frame, a message for each file that a file check covers, and waits for the verdict. It doesn't cover every upload.

Turning **Check files** off has two side effects. **Send file content**, the switch that adds the whole file to frames, turns off too, and the organization's file size limit no longer applies. Re-enabling **Check files** leaves **Send file content** off. To get the bytes back, she turns that switch on again, confirms, and allows about a minute for the change to spread.